A developer at a bakery wholesale business has just mounted the company's `ca.pem` and set `SSL_CERT_FILE=/etc/cma-server/ca.pem` in `.env`, so that an ordering agent can reach internal tools. His everyday shell exports proxy settings and some `ANTHROPIC_` variables, and he is about to restart things from there.

In a Docker Compose install of self-hosted Claude Managed Agents, the last step of mounting a private certificate authority's certificate is recreating the server container:

```bash
docker compose up -d --force-recreate cma-server
```

It must run in a terminal with no `ANTHROPIC_`, `CMA_`, `SSL_CERT_`, or proxy variables set, which rules out his usual shell as it stands. The command also needs the same `COMPOSE_FILE` value or `-f` options that started the stack. Afterward he allows the host of the ordering tools' Model Context Protocol (MCP) server and applies that change.